**Got `too_many_requests` inside a code execution result. What does it mean, and is it specific to shell commands?**

It means the rate limit for tool usage was exceeded, and it isn't limited to shell commands. Claude's code execution tool has two sub-tools, `bash_code_execution` for shell commands and `text_editor_code_execution` for file operations, and either one can return it.

`too_many_requests` is one of four `error_code` values shared by all of the sub-tools:

| Error code | Meaning |
| --- | --- |
| `too_many_requests` | The rate limit for tool usage was exceeded. |
| `invalid_tool_input` | The tool received invalid parameters. |
| `execution_time_exceeded` | The call ran longer than the maximum execution time. |
| `unavailable` | The tool is temporarily unavailable. |

Handle all four for both shell and file results.